Competitor analysis has a hierarchy: each company needs a name, a summary, a four-part assessment and a recommended response. A prompt to Claude can capture that hierarchy in nested XML and present it as the example to follow. The outer `<competitor>` element holds `<name>`, `<overview>`, `<swot>` and `<strategy>`, and `<swot>` in turn contains `<strengths>`, `<weaknesses>`, `<opportunities>` and `<threats>`. Such a nested template is a valid sample output when constraining Claude with examples.